A beekeeping supplier's developer is writing a setup checklist for a Rust tool that sends Claude many product FAQ prompts together and waits for the answers. The tool uses the Message Batches API via the Anthropic Rust SDK, and the wait brings one dependency step that belongs on the list:

```
cargo add tokio --features time
```

The reason is the pause between status checks. It calls `tokio::time::sleep`, which uses Tokio's `time` feature:

```rust
while batch.processing_status != MessageBatchProcessingStatus::Ended {
    tokio::time::sleep(std::time::Duration::from_secs(60)).await;
    batch = batches.retrieve(&batch.id).await?;
}
```

In this loop, `batches` is `client.messages().batches()` and `batch` is the submitted batch. The loop rests for 60 seconds, fetches the batch again and stops when its status is `Ended`. The developer puts the `cargo add` command on the checklist ahead of writing this loop.